**OpenTelemetry export on Free, Pro and Max plans**

OpenTelemetry export from Claude Code changed for Free, Pro and Max plans in version 2.1.359, dated January 5, 2027. Most sessions on these plans stopped exporting OpenTelemetry data to a collector when server-managed settings were the only place that named it. The change applied to most sessions on those plans rather than to all of them.